A Go service behind a dependency-audit product lists a session's threads and gets a mixed pile. Some belong to a big repository scan, and others have nothing to do with it. The developer has been sorting them by creation time.

Claude Managed Agents (beta) labels them already. The scan is a workflow run, one execution of an agent-written program whose agents each work in a session thread. A run's thread has the run's `workflow_run_id`, and so does the `session.thread_created` event that announces it. In the Go SDK the field is `WorkflowRunID`.

Threads outside any run, and their `session.thread_created` events, have `workflow_run_id` set to `null`. Go shows that as `""`, and Python shows `None`. The service groups threads by non-empty `WorkflowRunID` and puts those with `""` in a separate bucket.